**I've always stripped old thinking from chat history to save money. Is that still the right habit on the Claude API?**

The recommended approach for a later user turn is to send the thinking blocks back. The API decides by model whether to keep or strip them, and you are billed only for the blocks it keeps.

You may still leave out thinking from earlier turns, under two conditions. The first is that you are outside a tool loop, since returning tool results requires every thinking block of the turn in progress. The second is that you create no gap: a block that sits between two blocks you keep can't be removed.